**Simulators still running after everything is closed**

Léa, an agency developer, quit Claude Code Desktop, then quit Device Hub, the place where Xcode 27 manages simulators. The simulated phones Claude had booted were still running.

The order explains it. Claude Code Desktop skips shutting down the simulators it booted whenever Device Hub or Apple's Simulator app is running at shutdown time. If only Device Hub was running and Claude Code Desktop is still open, the devices shut down after Device Hub quits. If Apple's Simulator app was running, or Léa quit Claude Code Desktop before Device Hub quit, Claude Code Desktop doesn't shut them down.

These rules belong to the iOS Simulator pane, in public beta on macOS for Pro, Max, Ultra, Team, and Enterprise plans. HIPAA-configured Enterprise organizations and third-party provider users don't have it.